**Q: I'm building the support-agent side of a Zoom Cobrowse SDK setup. Am I right that the agent starts a new session and the customer joins it afterwards?**

No, it runs the other way. The `cobrowse-sdk` skill of the partner-built Zoom plugin, kept in Anthropic's `knowledge-work-plugins` GitHub repository, describes agent integration as joining a customer session that is already active. Two things are involved in that join. The first is a PIN, which is how the agent joins the active customer session. The second is an agent-role token, meaning a token that carries the agent role. Your agent-side integration with the Zoom Cobrowse SDK should therefore be planned as a join step: with the customer's session running, the agent enters it by PIN while using the agent-role token.